**How do I pin down when a stop command landed during a postmortem?**

*Reconstructing an incident timeline for a Claude Managed Agents session. My tooling indexes events by ID, and the interrupts are either keyed on nothing or missing altogether.*

Two separate behaviors can explain that. In the current implementation, interrupt events may have empty IDs, so an index keyed on ID can't be trusted for them. Locate such an interrupt by its `processed_at` timestamp together with the IDs of the events around it. An interrupt that is missing entirely may have been sent while the session was paused at its budget cap (`stop_reason: budget_reached`). That event is accepted but never persisted, so the event list holds nothing to find, and timestamps won't help. Only your own client-side record can show that it was sent.